**The step that comes before changing a Claude Mythos model ID**

An upgrade from Claude Mythos 5 starts with a check, not a code edit: does the organization have access to the new version? Access is restricted, going only to organizations that Anthropic has verified through programs such as the Cyber Verification Program. The model behind that restriction is Claude Mythos 5.2, which parallels Claude Fable 5.2. Switch the ID to `claude-mythos-5-2` only after access is confirmed.